**Q: I called `client.beta().organization().users().list(...)` in Rust hoping for user activity analytics and got `BetaOrganizationUser` items instead. Wrong method?**

Yes, you skipped the `analytics()` step in the chain. In the Anthropic Rust SDK, user activity comes from the beta method `client.beta().organization().analytics().users().list(UserListParams)`. It calls `GET /v1/organizations/analytics/users`, and awaiting it returns `Page<BetaAnalyticsUserActivity>`.

The method you called sends `GET /v1/organizations/users` and returns `Page<BetaOrganizationUser>`. The mix-up is easy to make because both accessors are named `users()` and both `list` methods take a parameter type named `UserListParams`. Check for `analytics` in the method chain and in the path. Under analytics, `list` is the only method that `users()` has.